**`startup()` (Claude Agent SDK for TypeScript)**

`startup()` pre-warms the CLI subprocess before `query()` is called. It was added in version 0.2.89 of the Claude Agent SDK for TypeScript, whose release note put the gain at a roughly 20x faster first query, provided the startup cost can be paid upfront. Version 0.2.111 then made `startup()`, together with `WarmQuery`, part of the public TypeScript API.